`write:rbac_groups` is chiefly the Admin API scope for Claude Enterprise group `POST` and `DELETE` endpoints, yet invite creation sometimes demands it too. `POST /v1/organizations/invites` always needs `write:members`. The Enterprise Admin API key must carry `write:rbac_groups` on top of that if the invite's `role` is `managed`, or if `rbac_group_ids`, the list of groups to assign on acceptance, is non-empty. Group assignment needs the added scope because it can grant the permissions attached to a group's roles.